**Q: I was counting on Claude Security's configuration audit to cover our build-time flags too. It does handle those, doesn't it?**

It does not. The Configuration Interaction Audit in the Claude Security plugin covers runtime configuration, meaning the config file and CLI, and excludes compile-time configuration. A second limit applies as well: the audit covers only combinations that are connected in code. Some interactions pass purely through data values and shared state, with no shared predicate, initialization or enforcement point (a code location where a security check executes). Those are caught only when their influence reaches an enforcement point. Claude is told to name that residue in the results instead of papering over it.